Each school year adds new teacher groups to a district's directory: `teach-a`, `teach-b`, and so on. The developer of a lesson-planning assistant on a self-hosted Claude Managed Agents server edits the access list every time, and wonders what happens to a teacher who also belongs to `it-tools-core`.

In an `auth.issuers` entry, the `group` value of a `roles` pair is either an exact name or a pattern. A `?` stands for one character, and a `*` stands for any run of characters.

```yaml
    roles:
      - group: "teach-?"
        role: user
      - group: "it-tools-*"
        role: developer
```

Now `teach-c` matches without an edit. A caller whose groups match several pairs gets the highest matching role, so the teacher in both groups receives the higher of the two. A caller who matches no pair gets `default_role` when the entry sets it.